A member who still has work saved in the old Claude Science desktop app can bring it into Claude by visiting claude.ai/move-claude-science. That work is not deleted just because access ended. The cutoff dates were December 16, 2026 in general and January 8, 2027 for Enterprise. The product that closed is the standalone desktop app, while Claude Science itself continues inside Claude.